**Question.** This Agent Skill matches files with a very wide glob and has Claude run several bash commands. Which concern level do those get, and what should my review notes contain?

**Answer.** Both are Medium concern in the enterprise risk tier assessment for Agent Skills. The glob falls under filesystem access scope, together with paths outside the Skill directory and path traversal (`../`), and the risk is that the Skill might access unintended data. The bash commands fall under tool calls, meaning instructions that direct Claude to use bash, file operations, or other tools.

Your notes should list every bash command, file operation, and tool reference so that you can review which operations are performed. If the Skill uses both file-read and network tools, consider the combined risk as well.